An engineering manager needs numbers before approving a sprint to rework an agent that makes dozens of independent lookups per question.

The candidate is programmatic tool calling in the Claude Messages API, where Claude writes a script that calls the tools, the code execution tool runs it, and Claude reads only the printout. A Claude Academy demo recorded in September 2026 measured it on Claude Sonnet 5 (`claude-sonnet-5`). One question, about which of 40 engineers were under 70% utilization, needed 41 tool calls either way.

The classic loop, with one tool call per response, took 42 requests and 1,124,799 input tokens, and cost $2.29. Programmatic tool calling took 3 requests and 28,486 input tokens, and cost $0.0667. Both runs used the same question, tools and model, at September 2026 prices.

Those figures are token costs only: code execution time is billed separately. Results may differ on newer models.